**Cross-role conflicts in Claude Enterprise connector permissions**

Connector permissions on Claude Enterprise custom roles are additive across roles, and the most permissive grant is the one that applies. Blocking a connector in one role therefore has no effect on a member who holds a second role that grants it. To surface these conflicts, each row on the Connectors tab shows a warning when other roles grant the same connector at a different level. The warning names those roles and links to them. Opening a linked role with unsaved edits prompts the admin to discard the edits first.